Renée runs a small roofing company and keeps her customer deals in GoHighLevel. Every Monday she wants to know where each job stands, which ones have gone quiet and what to do about them, and she does not want anything in her records changed without seeing it first.

Sales Pipeline for GoHighLevel, a MakeBox plugin listed in the Claude plugin marketplace on claude.com, covers those four needs. It lays GoHighLevel deals out on a board, picks out the deals that are stuck, and gives the next step for each one. It can also move, update or close deals, but only after the user approves the exact change. Renée can add it with the "Add to Claude" button on its listing, then review each proposed edit before it is made to a deal.